**Q: My understanding is that xlsx-author just has Claude write some Python and run it, with no Excel involved. Have I got that right?**

Yes. The xlsx-author skill in the earnings-reviewer plugin of Anthropic's financial-services repository tells Claude to write a short Python script and run it with Bash. The library it names is `openpyxl`, and its example script begins with these imports:

```python
from openpyxl import Workbook
from openpyxl.styles import Font, PatternFill
```

The skill is designed for headless managed-agent sessions, where no Office app is open, so the script creates the sheets, values and formulas and then saves the result as a `.xlsx` file under `./out/`. No live workbook is edited along the way.